**Session seems stuck on a tool call; I only print events**

*My Rust loop reads the event stream of a Claude Managed Agents session and logs what arrives. The agent's toolset uses `BetaManagedAgentsPermissionPolicy::auto()`. What could it be waiting for?*

Possibly for you. With the `auto` permission policy, a tool call can pause until it gets approval, and the answer has to come from your application's loop over the session's event stream. A loop that only logs never gives that answer.

Add an approval step to the loop that either asks a person or applies a rule of your own to the tool's name and input. For runs that nobody is watching, deny the paused call. Never write the handler to allow every paused call. Managed Agents is a beta API, reached through `client.beta()`.